**Production review for `url_policy`**

`url_policy` (`urlPolicy` in TypeScript) screens `navigate` URLs for Claude's beta browser toolset, and a simple host allowlist is far from enough for production. Areas to address include:

- Clicked links, submitted forms, redirects and a page's own requests, which only your driver sees.
- Hostnames and URLs taken from page content, which an attacker can choose.
- Parsing that follows the browser's behavior, not a plain string split for the hostname.
- Refusal of every scheme you don't intend to open, since the SDK doesn't check schemes.
- Container egress rules, for what no URL check can see.